Why did the agent stop improving the draft after only a few rounds? Kenji, who builds a grant-writing tool on Managed Agents in the Claude API, asks this after reviewing a session whose proposal still missed some criteria. He also wonders whether 50 rounds would be allowed.

The limit is visible on the session's `user.define_outcome` event, the echo of the input that told the agent what to produce. Its `max_iterations` field (a number or null) is the number of evaluate-then-revise cycles before giving up. The default is 3 and the maximum is 20, so 50 is out of range.

Kenji checks the value through the beta List Events endpoint, `GET /v1/sessions/{session_id}/events`. If the cycles ran out with criteria unmet, the `span.outcome_evaluation_end` event has the `result` `max_iterations_reached`. One final acknowledgment turn follows before the session goes idle, with no further evaluation.